An animation hobbyist named Kwame built an agent in which Claude assembles short cartoons with spoken lines. Every so often a character's line lands in the wrong scene, and Kwame finds out only by watching the whole clip.

He can have Claude check the timing itself. A video creation agent's system prompt, the instructions that guide Claude's work, can tell Claude to use the bash tool to run whisper.cpp and generate caption files with timestamps:

```
Use the bash tool to run whisper.cpp and generate caption files with timestamps to verify dialog placement.
```

The timestamps give Claude something concrete to examine when it verifies where each piece of dialog sits. This is an example of environment inspection, the practice of letting Claude observe the results of its actions. In Kwame's case, it helps Claude catch a misplaced line early.